**Which sources may supply URLs to a Bedrock agent's `web_fetch` tool**

Every source may contribute URLs for the `web_fetch` tool to fetch when a Managed Agents agent on Amazon Bedrock has no setting for this, and Terraform then reports the value as null. A null here therefore means all sources are allowed rather than none. The attribute's form is always an object. In the Anthropic Terraform provider, which is beta pre-release software, this read-only attribute is named `url_sources`, and the `anthropic_beta_bedrock_agent` data source exposes it under the `web_fetch` config.

```
tools.agent_toolset_20260401.configs.web_fetch
  url_sources  (Attributes)
```